**Every phone in our fleet is company-owned and enrolled. Can't I just scope the Claude for Intune protection policy to Intune-managed devices?**

Don't narrow it that way, even with a fully company-owned fleet. The app-protection policy for Claude for Intune has to cover unmanaged devices too, so avoid restricting it to Intune-managed devices through either the device-type setting or an assignment filter. The reason is that a copy of Claude for Intune installed from the App Store can be counted as unmanaged even though the phone itself is enrolled. A policy limited to managed devices then skips that copy, and the employee is signed out right after signing in. Let the policy apply to all device types, and assign it to a user group that includes everyone who will use the app.